**Q: My understanding is that Redacta only handles clinical identifiers like NHS numbers, so a card number or an IP address would be left untouched. Is that right?**

That is mistaken. Besides patient identifiers, the Redacta plugin on the Claude marketplace also replaces general personally identifiable information (PII). Its listing gives four examples: URLs, IP addresses, payment cards and account numbers. These are swapped for labelled tokens, just as NHS numbers, names, dates of birth, MRNs (medical record numbers), emails, phone numbers and postcodes are. The listing's wording is "general PII like URLs, IPs, payment cards and account numbers", which presents the four types as examples of the category.